An engineering manager is writing an onboarding note for new hires and wants to list exactly what arrives when they add the team's feature-toggle helper to Claude Code. She does not want to guess at the parts or their names.

The Unleash Feature Flags plugin contains three pieces. Two are skills: `featureops`, which manages feature flags with Unleash, and `migrate-gitlab-flags`, which moves a codebase from GitLab Feature Flags to a modern Unleash v8 server. The third is the bundled Unleash MCP server, which backs the skills and runs on the user's computer. Her note can tell new hires that everyday flag work belongs to `featureops`, while `migrate-gitlab-flags` applies to a codebase that still relies on GitLab's flags.